To make a setting apply in a Claude Code cloud session that began with one repository and has had none added, commit the setting to the repository. Because the session works from a clone, the committed file comes along, and Claude Code reads it there. The file to use is the shared project settings file, `.claude/settings.json`. Not every cloud session gets its full contents: certain sessions, a project's cloud threads among them, load a smaller portion of it.